Lena works on Linux in a large repository and launches Claude Code from a subfolder. She approved a Bash command with "Yes, and don't ask again", looked in that subfolder for the saved rule, and found nothing.

When started in a subdirectory of a git repository, Claude Code reads and writes `.claude/settings.local.json`, the personal per-project settings file, at the repository root, and the approval holds across the whole repository. In a worktree, the file at the main checkout's root is used.

The local file stays alongside the shared `.claude/settings.json` instead in these cases:

- outside a git repository
- when the repository root is your home directory
- on Windows
- when your user doesn't own the repository root or its `.git` or `.claude` entry

None of these apply to Lena, so her rule is at the root.